Having no Anthropic organization doesn't block a vendor's customer from applying for zero data retention (ZDR) on Claude Platform, because the customer can create one from the link the vendor sends. The person who applies must be an admin of that organization. A customer with an existing approval from Anthropic uses the link differently, connecting the vendor's user profile rather than applying again. The link in all these cases is the enrollment link.